**Reading one MCP tunnel certificate through the Claude Admin API**

An MCP tunnel can have certificates registered on it, and each certificate has its own ID. The Claude Admin API includes a beta endpoint, Get Tunnel Certificate, that looks up exactly one of these certificates. The endpoint is deprecated: it has been superseded by `/v1/tunnels` on the Claude API and is scheduled for removal once a migration window ends, so it matters mainly to people maintaining older integrations.

The request is a GET to this path:

```
GET /v1/organizations/tunnels/{tunnel_id}/certificates/{certificate_id}
```

Two IDs locate the certificate, and both are strings placed in the path. `tunnel_id` identifies the Tunnel, and `certificate_id` identifies the Tunnel Certificate.

A successful call returns a `BetaOrganizationTunnelCertificate` object. An example 200 response looks like this:

```json
{
  "id": "tcrt_01JmWq4ZxnBvR7tKpY2sLdH9",
  "archived_at": "2024-11-01T23:59:27.427722Z",
  "created_at": "2024-10-30T23:58:27.427722Z",
  "expires_at": "2024-10-30T23:58:27.427722Z",
  "fingerprint": "9f86d081884c7d659a2feaa0c55ad015a3bf4f1b2b0b822cd15d6c15b0f00a08",
  "tunnel_id": "tnl_01Hx9Kp2RtQvMn3sWbYdLcF8",
  "type": "tunnel_certificate"
}
```

Seven fields appear in this example: the certificate's `id`, three timestamps (`archived_at`, `created_at` and `expires_at`), a `fingerprint`, the `tunnel_id`, and a `type`. The `type` value is `"tunnel_certificate"`. The two identifiers can be told apart at a glance in this sample, since the certificate ID begins with `tcrt_` while the tunnel ID begins with `tnl_`.